Picture an Owner in a Claude Enterprise organization who responds to a circuit breaker trip by rotating the Inference hooks signing secret, repairs the AI security server, and waits. Enforcement never returns unaided, because the rotation stopped Anthropic's checks on whether the server had recovered. Changing any other Inference hooks setting after the trip has the same effect. The remaining route is to switch **Enforce verdicts** on again when the server is healthy, since automatic recovery needs settings untouched from the moment of the trip.